Among the compliance credentials that Anthropic names for commercial offerings like the Anthropic API and Claude for Work, a single one has AI Management Systems as its subject. Its full designation is ISO/IEC 42001:2023. It should not be confused with ISO 27001:2022, which Anthropic also maintains and which deals with Information Security Management. Consumer plans, such as Claude Free, Pro and Max, are treated separately from this commercial list.